**October 5, 2026: Google add-in values in `product_surface`**

`office_agents/google_docs`, `office_agents/google_sheets`, and `office_agents/google_slides` were first recorded by the Compliance API on October 5, 2026. They are values of `product_surface`, the field naming the product behind a Claude Enterprise local session. A Google add-in session whose most recent activity fell on or before that date can show plain `office_agents` instead. Should the user work in that session again, the label switches to the matching Google value.